**Q: I assumed every large organization rolling out Claude Code should deploy Claude apps gateway. Is that right, or is Claude Enterprise the better choice?**

Company size isn't the deciding factor. Claude apps gateway, Anthropic's self-hosted gateway for Claude Code, is built for organizations that are required to, or choose to, send inference through their own cloud provider. Data residency rules are one example of such a requirement. If nothing pushes you toward your own cloud, and you want features like SCIM provisioning or Claude Code on web and mobile, Claude Enterprise may suit you better. Start by asking whether inference has to run through your cloud provider account; a yes points to the gateway.